**SessionStart hooks and `@` file mentions in Claude Code 2.1.47**

SessionStart hook execution was deferred in Claude Code 2.1.47 to improve startup performance, and the changelog reports that this reduced time-to-interactive by about 500ms. `@` file mentions also became faster in that release. File suggestions appear sooner because Claude Code pre-warms the index on startup and uses session-based caching with background refresh.